Rather than deleting pods by hand until things go quiet, the operator of a tool-rental chatbot wants a repeatable way to bring everything down before reverting. In a Kubernetes redeploy of self-hosted Claude Managed Agents, the sandbox side stops first. For each environment, with its namespace after `-n`, scale the dispatcher (which manages sandboxes) to zero, wait up to 2 minutes for its running pods to go, and delete the sandbox pods:

```bash
kubectl -n cma scale deployment cma-dispatcher --replicas=0
kubectl -n cma wait --for=delete pod -l anthropic.com/role=dispatcher \
  --field-selector=status.phase=Running --timeout=2m
kubectl -n cma delete pod -l anthropic.com/role=sandbox
```

The servers follow, in the `cma-server` namespace, with a 90-second wait. `$server` holds the server Deployment's name.

```bash
kubectl -n cma-server scale deployment/$server --replicas=0
kubectl -n cma-server wait --for=delete pod -l anthropic.com/role=server --timeout=90s
```